A team that wants to run Claude agents on its own server, for example to use scheduled deployments there, first needs to be granted access. The request goes to the team's Anthropic account team, and the product to ask for is self-hosted Claude Managed Agents. Members of a Claude Console organization that was already given access only need to sign in and select that organization.